**Is `tracer_provider:` a top-level argument of `Anthropic::Client.new`? That was my guess for configuring tracing in Ruby.**

It goes one level down. The Anthropic Ruby SDK client takes its OpenTelemetry settings through a single option, `open_telemetry:`, whose value is a hash. Among that hash's keys are `tracer_provider:` and `traces:`.

```ruby
client = Anthropic::Client.new(open_telemetry: {tracer_provider: OpenTelemetry.tracer_provider, traces: {content_mode: :content}})
```

Here `tracer_provider:` names the OpenTelemetry tracer provider that the client uses, and `OpenTelemetry.tracer_provider` is an example value. The `traces:` key holds a nested hash, which in this line sets the content mode to `:content`. Register the tracer provider with `OpenTelemetry::SDK.configure` before the first call that should be traced.